A theater's box-office agent calls its model through a company relay that accepts exactly the requests the Claude API accepts. For a year the relay took one permanent key. Now its owners will expect that key in a different header.

That change moves the self-hosted Claude Managed Agents server from one setup to another. While a model gateway speaks the Claude API's request format and takes one long-lived credential, the server keeps the default `anthropic` provider, and `ANTHROPIC_BASE_URL` holds the gateway's address. Any of three conditions calls for the `gateway` provider instead: short-lived tokens, a credential in another header, or model IDs that are the gateway's own.

The new header meets the second condition, so the developer sets these two values, along with the gateway's `url`, `model_map`, and `credentials`:

```yaml
inference:
  provider: gateway
  gateway:
    format: anthropic-messages
```